The IT department at a university built its ticket-triage helper on the Claude Agent SDK, and the maintainer has blocked out a week to protect it from "stale reasoning" errors. That week may be unnecessary.

The errors come from preserved thinking: on models such as Claude Fable 5.2, each `thinking` block's `signature` records the conversation that produced it, and editing that conversation later invalidates the block. A migration is only for applications whose own code can make such edits. There is nothing to migrate when Claude Code, claude.ai or Claude Managed Agents manages the conversation history.

The Claude Agent SDK qualifies on one condition: it manages the history, and the system prompt given to it stays the same. The maintainer should check that prompt. If it is constant, the work ends there. If it gets rebuilt mid-conversation, say with the current queue length, the helper is in scope.